**Q: Marked every tool `defer_loading: true`, got a 400 from the Claude API. Why?**

The `tools` array should hold at least one tool that isn't deferred, and a tool search tool counts toward that. A request in which all tools are deferred is rejected with a 400, with one exception that needs two things together: the request sends the `inline-tools-2026-09-15` beta header, and `messages` contains a `tool_addition` block, the block that adds a tool from a `role: "system"` message.

The exception has a price. With everything in `tools` deferred, the first tool you define by value, that is, with its full definition inside the message, costs one full cache miss. The recommended setup is to leave one non-deferred tool in `tools` from the first request.